**I'm new to hooks and want to show my agent's notifications in my own interface. What information will I have to display?**

In the TypeScript Agent SDK, a hook is a callback that you attach to an event, and the event you want is `Notification`. Its input type is `NotificationHookInput`, recognizable by `hook_event_name: "Notification"`. Two strings always arrive: `message` and `notification_type`. A third, `title`, is optional, so your interface needs a fallback for notifications that come without one. The input also extends `BaseHookInput`, which supplies common fields such as `session_id` and `cwd`.

```typescript
function render(input: NotificationHookInput) {
  const heading = input.title ?? input.notification_type;
  console.log(`${heading}: ${input.message}`);
}
```